**The lazy-authentication gate: required steps**

The gate is the check in a lazy-authentication MCP server that refuses a `tools/call` from Claude when the tool is protected and the request has no valid bearer token. In that case it does the following:

- It responds with HTTP status `401`.
- It sets a `WWW-Authenticate: Bearer` header whose `resource_metadata` parameter points at the server's protected resource metadata document.
- It optionally adds a `scope` parameter.
- It returns from the handler before calling the MCP SDK.

The check stays ahead of `transport.handleRequest` even when the server uses stateful Streamable HTTP sessions.